Edits to a Claude API application's code go ahead without a second confirmation once the developer has asked for more speed, yet anything that makes the application cost more is held back. Such a change arrives as a priced proposal, and it is written in only after a cost limit large enough to cover it has been chosen. The edits that are made remain uncommitted proposals until measured. This split applies when the request reads like:

```
/claude-api latency-optimize make it faster
```